A technician for a hotel chain has to set up lobby phones, hand out numbers and restart frozen handsets at properties far from her desk. Each hotel is a Zoom sub account, and she wants to know what permission her tooling needs.

The classic OAuth scope `phone:master` lets an app view and manage all sub accounts' Zoom Phone information. The scopes reference shipped in the Zoom plugin for Claude (`partner-built/zoom-plugin`, anthropics/knowledge-work-plugins) ties it to number APIs such as "List phone numbers", "Update a phone number", "Assign phone numbers", "Add BYOC phone numbers", "Add peering phone numbers", "List BYOC SIP trunks" and "List ported numbers".

Hardware is covered by "Update a device", "Delete a device", "Reboot a desk phone" and "List firmware update rules". Shared spaces are covered by "Generate activation codes for common areas" and "Add a Zoom Room to a Zoom Phone".